**Q: Our clients retry, so I assume the error count at the backend overstates how many users were hurt. Correct?**

Correct. As the `incident-investigate` checklist in Anthropic's claude-tag-oncall plugin explains, a retrying client turns one failed user action into several failed calls further in. Inner-layer error counts therefore overstate impact, which should be measured at the outermost layer, though they accurately describe the load on the dependency.

The distortion reverses once a limiter, load shedder or circuit breaker trips. The traffic observed behind it is only what was admitted, so read the rejected/dropped counter or the client-side attempts to learn what was actually asked for.